Volunteers at a pet shelter ask a Ruby chat assistant whether an animal is still available. The developer prefers one small class per action and would rather not translate each into JSON by hand.

That style matches the beta tool runner in the Claude Ruby SDK, which runs tools when Claude calls them. A tool is a subclass of `Anthropic::BaseTool` with three parts: `doc` gives the tool description, `input_schema` names the class describing the expected parameters, and `call(input)` does the work.

```ruby
class CheckPetInput < Anthropic::BaseModel
  required :name, String, doc: "The animal's name"
end

class CheckPet < Anthropic::BaseTool
  doc "Check whether an animal is available for adoption"
  input_schema CheckPetInput

  def call(input)
    JSON.generate({name: input.name, available: true})
  end
end
```

The Ruby SDK automatically converts this into the appropriate JSON schema format. An instance, `CheckPet.new`, is passed in the `tools` list of `client.beta.messages.tool_runner`.